**When the same finding keeps coming back in Claude Code reviews**

If `/code-review`, Claude Code's clean-context reviewer, has raised one particular problem on several occasions, it may be worth turning that finding into a written rule. The rule is most useful somewhere Claude will see it as each new session begins. In Claude Code, the file read at that moment is CLAUDE.md.